Gateway troubleshooting in Claude Desktop on third-party (3P) begins with the message that the app shows. When the app doesn't work with an LLM gateway, the problem falls into one of five groups: sign-in, certificate, model picker, context window, or Auto mode. For example, `OIDC discovery failed (HTTP 404)` is a sign-in error, while `SSL certificate verification failed (UNABLE_TO_VERIFY_LEAF_SIGNATURE)` is a certificate error. Problems that aren't specific to a gateway are handled by general installation and setup troubleshooting instead.